**I keep hearing that Claude Code can do work before I even sit down at my desk. What is that feature called, and what is it supposed to do?**

The feature is called routines. The description of the Code with Claude session on building a proactive agent workflow with Claude Code says: "Routines turn Claude Code into a proactive teammate that reads your repo and opens a PR before you've opened your laptop." Here "repo" is the developer's code repository and "PR" is a pull request. In that account, Claude Code has read the repository and opened the pull request by the time the developer starts working. The description also says attendees will see one routine built end to end.